Faster first versions of complex models, according to one customer, leave teams more time to refine them, test inputs and assumptions, and explore scenarios and trade-offs, which leads to richer and deeper client discussions earlier. A different customer reported that investment analysts build and update coverage models and pressure-test their work with a step-change in efficiency. Both accounts, quoted by Anthropic when it announced Claude for Microsoft 365, concern Claude for Excel.